**Q: We have no closed work orders to feed Claude for Manufacturing yet. I assume the intake skill just refuses to give a bid/no-bid until we do?**

That assumption is mistaken. With no cost history, the `customer-inquiry-intake` skill in Claude for Manufacturing tells Claude to score the bid/no-bid recommendation on capability and dates alone, and to say that it did so. Normally the score also uses actual cost on comparable prior jobs, taken from closed work orders in the ERP (NetSuite or Infor M3). Without closed work orders there is no comparable job, and without a comparable the commercial half of the judgment is missing. You still get `bid` or `no_bid`, with a statement that the cost side was not part of the score.